Searching Claude's reply for the words "yes" or "no" is how a pet-adoption board currently decides whether to hide a post. The developer wants a verdict that code can read directly.

Binary content moderation, where each message is either moderated or not, can use a JSON reply. Anthropic's Python example `moderate_message(message, unsafe_categories)` ends its prompt with the instructions below. The braces are doubled because the prompt is an f-string.

```python
assessment_prompt = f"""...
Respond with ONLY a JSON object, using the format below:
{{
"violation": <Boolean field denoting whether the message should be moderated>,
"categories": [Comma-separated list of violated categories],
"explanation": [Optional. Only include if there is a violation.]
}}
Do not include markdown formatting or code fences in your response."""
```

`"violation"` is the Boolean decision, and `"categories"` lists which unsafe categories the message violated. `"explanation"` is optional and is included only if there is a violation. The last line asks for bare JSON, which the example passes straight to `json.loads`.